Three days after posting a front-desk job, a yoga studio owner already knows that a dozen applicants are not right. She is inclined to wait a couple of weeks before telling them, thinking a quick rejection would feel cold.

The hiring-screener skill in Anthropic's Small Business plugin takes the opposite view, summed up as "Fast beats gentle." By its reasoning, two weeks of silence costs the owner far more goodwill than a clear no on day three. It therefore says to send declines as soon as the decision is real.

The condition matters: the trigger is a settled decision. For the twelve people she has truly ruled out, the decline goes now, once she has approved it, since the skill sends candidate messages only with the owner's approval.